**The workspace ARN on Claude Platform on AWS**

The workspace ARN (Amazon Resource Name) is the identifier that AWS IAM policies use to grant or deny access to a specific Claude Platform on AWS workspace. Workspaces are the platform's primary IAM resource. The format is:

```text
arn:aws:aws-external-anthropic:{region}:{account-id}:workspace/{workspace-id}
```

The `{workspace-id}` part of the resource segment is the `wrkspc_`-prefixed ID, the same value that API calls pass in the `anthropic-workspace-id` header.